**Q: I want to trace self-hosted sessions back to the Slack conversation they came from. Is saving the thread timestamp enough?**

No. A Slack timestamp identifies a message only within one channel, so record the channel ID with it. For Claude Tag sessions, a Claude Code self-hosted runner (public beta, Team and Enterprise plans) gives the wrapper script three variables:

- `CLAUDE_CODE_REMOTE_SLACK_THREAD_URL`: the link to the thread, for a session belonging to one Slack thread
- `CLAUDE_CODE_REMOTE_SLACK_THREAD_TS`: that thread's timestamp, such as `1700000000.000100`
- `CLAUDE_CODE_REMOTE_SLACK_CHANNEL_ID`: the channel or direct message the session serves or its thread is in, such as `C0123ABCDE`

Any of them can be unset, and the timestamp can be set when the URL isn't, so check each variable separately.